A vendor manager keeps a spreadsheet of every outside service his company uses, with a column for who actually runs it and who handles the data. A team has started using Claude through their Azure account, and he is unsure whether to write Microsoft or Anthropic in that column.

For Claude in Microsoft Foundry hosted on Azure, the entry is Anthropic. Anthropic operates the inference, meaning the running of the model to answer requests, and Anthropic is the data processor.

The Azure side still matters for his records. Claude runs in the customer's Azure environment with the authentication, billing and governance controls the customer already uses, and the customer can choose where inference is processed. So the environment and controls are Azure's, while operating the model and processing the data fall to Anthropic.